"No seat tier assigned" is a message that can appear on the Claude for Government **Usage** page. A seat tier is the allowance package an administrator assigns to a user, and the message means that the user does not have a seat yet. As a result, the page has no allowance to show and the user cannot send messages to Claude. The fix is to ask the organization owner to assign a seat.